Nadia manages a team budget. A contractor's screenshot shows costs beside each model name, but on her team's Amazon Bedrock setup the same list shows none, and she suspects a broken install.

Nothing is broken. Claude Code's `/model` picker shows prices when it talks to the Anthropic API, either directly or through an LLM gateway that proxies it. There, the price on a row is the price of the model that row selects. On third-party providers such as Amazon Bedrock, and on the Claude apps gateway, the provider or gateway determines what the customer pays, so picker rows show no price.

Even where it appears, the price is a display label only. It doesn't affect which model a row selects or what the provider bills. Nadia's costs are set by Amazon Bedrock, and the missing labels change nothing about them.